`/ai-governance-legal:policy-starter`, a command in the `ai-governance-legal` plugin from Anthropic's claude-for-legal repository, produces a first-draft firm AI usage policy.

```
/ai-governance-legal:policy-starter
```

The draft is sourced from published model policies (ABA, state bars, ILTA, CLOC, NIST, EU AI Act, peer policies) and adapted to the practice profile that the plugin keeps for the team. What it produces is a draft for attorney review, not a finished policy.